# What a Claude Code cloud session is

Claude Code is usually pictured running in a terminal on a developer's own computer. A cloud session moves that work to cloud infrastructure, which Anthropic manages by default. You select a GitHub repository and submit a task. Claude clones the repository into an isolated virtual machine (VM), makes its changes there, and pushes a branch for you to review. No local setup is involved.

## Who has access

Cloud sessions come with the Pro, Max, Ultra, and Team plans. Enterprise access carries a condition: the user needs a seat that includes Claude Code.

## Where a session begins

There are four entry points:

- claude.ai/code in a browser
- the Claude mobile app
- the Desktop app, with **Cloud** selected
- a terminal, with the command below

```bash
claude --cloud
```

The places for starting a session and the places for talking to it are not the same list. Once a cloud session exists, the conversation takes place on claude.ai, in the mobile app, or in the Desktop app. The terminal appears among the starting points but not among the chat surfaces.

## How usage is counted

The virtual machine has no separate charge. A cloud session instead counts toward the usage limits of your plan, together with everything else you do in Claude and Claude Code. A Max subscriber who chats with Claude in the morning, runs Claude Code locally at noon, and starts a cloud session in the afternoon has all three activities counted toward the same plan's limits.